`anthropic-storage-broker-` and `anthropic-review-broker-` are name prefixes of roles in Anthropic's AWS account, `804820989669`. In Enterprise Frontier Safeguards (beta) customer-owned storage on Amazon S3, your `review` IAM role trusts only roles whose names start with the second prefix, and your other six roles trust only names that start with the first. A matching name isn't enough. The caller must be in Anthropic's AWS organization, and each role requires your external ID and a source identity from that role's permitted set. Your setup file contains every role's full policy.